**I opened `/config` in Claude Code expecting every setting, but the list is tiny. Is something broken?**

Nothing is broken. The **Config** tab that you reach by running `/config` in Claude Code's terminal interface shows only a short set of personal options, for example theme, editor mode, and verbose output. It does not list every settings key; for other keys, you can edit a settings file yourself.

Select an option in the tab to change it, and Claude Code saves the change. If you already know which option you want, skip the menu and pass `key=value` directly:

```
/config verbose=true
```